`resultType` is a string field in `ListResourcesResult`, the result of an MCP `resources/list` request. It indicates the type of the result so the client can work out how to parse the object. Servers implementing Model Context Protocol version 2026-07-28 MUST include it. For backward compatibility, a client that gets a result from a server on an earlier protocol version, which does not send the field, MUST treat the missing value as `"complete"`.

```json
"resultType": "complete"
```